`client.Beta.Messages.NewToolRunnerStreaming` creates the streaming tool runner, a beta feature of the Anthropic Go SDK for the Claude API. The runner combines streaming with tool use: it builds each message from the stream and runs the tool calls in that message on the developer's behalf. It is reached through the `client.Beta` namespace.

```go
// tools: []anthropic.BetaTool, params: BetaMessageNewParams
runner := client.Beta.Messages.NewToolRunnerStreaming(tools, anthropic.BetaToolRunnerParams{BetaMessageNewParams: params, MaxIterations: 5})
```